# Worked example: exposing an internal documentation server through an MCP tunnel

A team runs a Model Context Protocol (MCP) server for its documentation in a private network and has a Kubernetes cluster. It wants both an agent and a Messages API application to use the server. The team has access to MCP tunnels on Claude Platform, a research preview on the Claude API.

**Prerequisites.** The cluster satisfies the deployment-target requirement; a VM with Docker and Docker Compose would have worked too. The private MCP server already exists. That leaves a tunnel, authentication to the Tunnels API, and outbound connectivity.

**Tunnel.** The team lets the Helm chart's setup hook create the tunnel during install. Creating it in the Claude Console or through the API were the other choices.

**Authentication.** The team chooses programmatic access, which is based on Workload Identity Federation. An engineer confirms the three requirements: permission to manage federation rules, an OIDC issuer that is registered, and a federation rule scoped to `workspace:manage_tunnels`.

**Egress rules.** Three paths are opened:

| From | To | Port | When |
| --- | --- | --- | --- |
| Setup component | `api.anthropic.com` | 443 TCP | Provisioning, token rotation |
| cloudflared (tunnel connector) | Tunnel edge: `198.41.192.0/19`, `2606:4700:a0::/44` | 7844 TCP and UDP | Runtime |
| Proxy (routing component) | The documentation MCP server | Its configured port | Runtime |

**Using the server.** The exposed server gets a hostname beneath the tunnel domain, `docs.<your-tunnel-domain>`. The team attaches that hostname to its agent in the Claude Console. The Messages API application passes the same hostname through the MCP connector. The beta header for the feature is `mcp-client-2026-11-21`.